`extract_info(pdf_path, haiku_prompt)` is the Python function that performs one sub-agent extraction in the Claude Cookbook recipe "Using Haiku as a sub-agent" (March 13, 2024). It renders the PDF's pages as base64-encoded PNGs using the recipe's helper `pdf_to_base64_pngs`, sends them with the prompt to Claude Haiku 5.5, and returns a tuple of the extracted text and `pdf_path`. Here `client` is `Anthropic()` and `MODEL_NAME` is `"claude-haiku-5-5"`.

```python
def extract_info(pdf_path, haiku_prompt):
    base64_encoded_pngs = pdf_to_base64_pngs(pdf_path)
    messages = [
        {
            "role": "user",
            "content": [
                *[
                    {
                        "type": "image",
                        "source": {
                            "type": "base64",
                            "media_type": "image/png",
                            "data": base64_encoded_png,
                        },
                    }
                    for base64_encoded_png in base64_encoded_pngs
                ],
                {"type": "text", "text": haiku_prompt},
            ],
        }
    ]
    response = client.messages.create(model=MODEL_NAME, max_tokens=2048, messages=messages)
    return "".join(block.text for block in response.content if block.type == "text"), pdf_path
```